**I'd rather not flip our live Managed Agents agent to a new model and hope. What's a sensible way to try it out?**

Test on a copy. Begin with the new model's prompting guide and use it to draft revisions in three places: the agent's system prompt, its skills, and the messages you send. Next, give a copy of the agent the new model, those draft prompts, the model settings you've chosen (such as `effort`), and the advisor you've picked, which is a second model the agent consults. Run your typical tasks on both the original and the copy, then compare results, cost and latency. Do all this before you update the real agent in Claude Managed Agents (beta).